**Q: Plugins API: I want to back up our plugin files locally. Does downloading count as read or write?**

Downloading is a read. Give your Enterprise Admin API key `read:plugins`, which covers downloading plugin files plus reading plugins and their settings.

A backup job has no use for `write:plugins`, and that scope carries real power. It uploads plugins and versions, chooses which version members are served, changes installation settings, and deletes plugins, including members' personal ones. It also wouldn't get you the downloads, since it doesn't cover read endpoints. If you later want the same key to upload files again, select both scopes.